Because the terminal can't draw the `Svg` element, a planned chart for the band above the Claude Code prompt had to take another form. The first proposal had specified `Svg` for plotting context use turn by turn. The finished version instead prints block characters in a row, for example `last turns ▁▂█`. This switch was one of the iterations recorded for the Token Weather mod in anthropics/claude-code-playground on GitHub.